Before launch, an auction house's developer wants to be sure that a lot is never withdrawn on an approval that came after the Claude agent was interrupted. Withdrawal is a custom tool in Claude Managed Agents, so the house's application performs it.

The signal to wait for is on the event stream. After sending a `user.tool_confirmation` that approves the call, run the tool only when the server echoes your `allow`. A confirmation for a call that an interrupt closed still returns 200 but is never echoed.

One ordering rule matters. The echo can wait for earlier calls in the same turn. Suppose the agent first asked for a lot's bid history and then for the withdrawal. The client must send the history's `user.custom_tool_result` without waiting for the withdrawal's echo, because that echo may not arrive until the earlier call has been answered.